**Telling why Anthropic asked for a self-hosted runner**

A spawn-runner hook in the self-hosted runner's orchestrator can read the reason Anthropic sent its request, for instance `resumed` or `runner_lost`. The hook should allow for an unset value, since nothing is set if the request came without a reason. Since Claude Code 2.1.318, the hook's environment carries this information in `CLAUDE_RUNNER_SPAWN_REASON`.